# Questions PHP developers ask about Claude Message Batches

A message batch is a set of Claude API message requests submitted together. These answers cover the Claude PHP SDK.

**Where do I start a batch?**
Call `$client->messages->batches->create(requests: [...])`. The array of request entries goes in the named argument `requests:`, and the rest of the Message Batches API hangs off the same `$client->messages->batches` object.

**Is `customId` an acceptable way to label a request?**
No. Two spellings of the ID key work in a request entry: `customID` and `custom_id`. A key typed as `customId`, with a lowercase final letter, is transmitted unchanged, which leaves the request without a `custom_id`.

**Can I fetch everything with `results()`?**
That method is not part of the PHP SDK. Batch output has a single entry point, `$client->messages->batches->resultsStream($batch->id)`.

**Will the first result belong to the first request I sent?**
There is no such guarantee, because results arrive in any order. Read `$entry->customID` on each result and use it to find the matching request. On a result the property is named `customID`, whichever of the two valid key spellings the request used.

**What changes if my batch needs `betas:`?**
Switch to `$client->beta->messages->batches`. The names there are identical to the ones under `$client->messages->batches`, and both `create()` and `resultsStream()` take a `betas:` argument. With `$requests` holding the entries and `$betas` holding your beta value, the two calls look like this:

```php
$batch = $client->beta->messages->batches->create(requests: $requests, betas: $betas);

// after the batch has ended
foreach ($client->beta->messages->batches->resultsStream($batch->id, betas: $betas) as $entry) {
    echo $entry->customID, "\n";
}
```